# Code review: a launcher that stops Claude Code from saving sessions

**Submitted script**

```bash
#!/bin/sh
# job-env.sh exports CLAUDE_CODE_SKIP_PROMPT_HISTORY for throwaway scripted runs
. "$HOME/job-env.sh"
exec claude
```

**Comment 1: the exported variable leaks into daily work.** `CLAUDE_CODE_SKIP_PROMPT_HISTORY` is a deliberate opt-out meant for ephemeral scripted sessions. This launcher starts interactive sessions, and each of them inherits it. Claude Code then writes no transcript and no prompt history, the session never shows in `--resume`, `--continue`, or up-arrow history, and users see `Transcript saving is off — CLAUDE_CODE_SKIP_PROMPT_HISTORY is set`.

**Comment 2: remove it before launch.** A wrapper script is one of the routes by which the variable arrives unintentionally; a shell profile or a parent process that exported it can do the same.

```bash
#!/bin/sh
. "$HOME/job-env.sh"
unset CLAUDE_CODE_SKIP_PROMPT_HISTORY
exec claude
```

Anyone with a session already open must start a new one. Claude Code doesn't save the current session's messages retroactively.

**Comment 3: nesting is a separate case.** If this launcher runs inside another session that has saving turned off, such as a `claude -p --no-session-persistence` run, the new interactive session can show a different notice: `Transcript saving is off — inherited CLAUDE_CODE_CHILD_SESSION marker`. The user should enter `/export` to keep a copy of that conversation, exit, and start `claude` from their shell with `CLAUDE_CODE_FORCE_SESSION_PERSISTENCE=1` set so that the next session is saved.

**Comment 4: check teammates' versions.** Before v2.1.337, Claude Code didn't save an interactive session that was started inside another session.